**Turning the SCIM welcome email on or off, as logged by the Claude Compliance API**

Switching an organization's SCIM-provisioned welcome email on or off creates an entry in the activity list at `GET /v1/compliance/activities`. The resulting state is always reported, as the boolean `enabled`. The state before the switch is less certain to appear: `previous_enabled` is optional and can be null. Entries of this kind in the Claude Compliance API have the type `org_sso_scim_welcome_email_toggled`.